# Four mistaken assumptions about what a message thread holds

Message threads, a beta on the Claude Messages API enabled by the header `message-threads-2026-08-12`, store a conversation briefly on the server. A create request opens a thread, and continue requests append to it. Developers who picture the thread as an editable, complete record tend to make these errors.

**"I can overwrite old turns with a summary."**
A thread only grows by appending, so its earlier turns can't be replaced. Compaction means a new thread: your code produces the summary, and you send it as a normal message in a fresh create request that includes `system` and `tools` again.

**"Every response Claude returns is saved."**
A thread is bound to a single model. When server-side fallbacks hand the turn to another model, `usage.iterations` contains a `fallback_message` entry, and the API does not store that response. Send the full conversation from your own copy in a new create request instead of continuing.

**"A response with invalid structured output is still part of the thread."**
Output that never matches its schema ends with `stop_reason: "schema_enforcement_failed"`, or produces an `error` event when streaming. The API might not store it, even though the SDK's thread helper can keep it, so the two records may differ.

**"Once I set `cache_control`, the first turn is cached."**
A thread does no caching by itself, and setting a breakpoint is not enough on a short conversation. Caching starts only when the entire conversation, with `system` and `tools` counted in, reaches the minimum cacheable length.